**Capacity planning: whose quota does a consultation spend?**

*We run `claude-sonnet-5` as executor with `claude-opus-5-6` as advisor, and another service calls `claude-opus-5-6` directly. Do they compete?*

They do. Calls made through Claude's advisor tool (beta, Messages API) draw on the same per-model rate-limit bucket as direct calls to the advisor model, so consultations and your other service share the `claude-opus-5-6` bucket. The symptoms differ by role. When the advisor is rate-limited, the request succeeds and the `advisor_tool_result` block carries `error_code: "too_many_requests"`, after which the executor continues without further advice. When the executor, here `claude-sonnet-5`, is rate-limited, the entire request fails with HTTP 429.